Before onboarding a new customer to Enterprise Frontier Safeguards (EFS), confirm that the customer qualifies as eligible, since eligibility has to hold at the point you begin serving them. A customer of yours who isn't eligible can't be served with EFS through this kind of offering. The kind in question is the promptable offering, one of the two classifications (the other is non-promptable) that decide which end customers EFS can reach.